An event-ticketing bot on `claude-sonnet-5-5` builds its Messages API tool list fresh for every request, adding a seat-upgrade function once the customer has picked a show. On that turn, none of the conversation is read from the prompt cache, even though the system prompt and history are identical.

The cause is ordering. `tools` comes first in the cached prefix, the opening stretch of the prompt that prompt caching reuses. Editing the array therefore invalidates the cache for the entire conversation.

Mid-conversation tool changes let the bot vary which tools the model can use between turns while that prefix stays intact. The full set is declared once in `tools`, and `tool_addition` or `tool_removal` blocks in a `role: "system"` message switch availability. The feature is in beta and needs a beta header, `inline-tools-2026-09-15` or `mid-conversation-tool-changes-2026-07-01`, depending on the platform.